One tool in Dmitri's data pipeline keeps failing whenever Claude Code runs it under Bash sandboxing, the feature that limits where Claude's shell commands can write and which hosts (websites or servers) they can reach. Tired of the failures, he considers exempting a whole family of commands with one sweeping rule.

The setting for exemptions is `sandbox.excludedCommands`, which holds command patterns. A command that matches one of them can run unsandboxed, and it then has the same access to files and hosts that Dmitri himself has. The sandbox's limits on writing and on network destinations no longer hold that command back.

For that reason, patterns should stay narrow. Dmitri should write a pattern that matches the one failing command, not a broad one that also releases commands that work fine inside the sandbox.